A finance team preparing to pay for Claude needs three details. The amount follows what the account really used during the month. The payment is made in USD, with no other currency offered. It can be settled by credit card or through an invoice. Together these are the billing and payment terms of the Claude API.